**The Claude Security plugin for Claude Code includes MITRE's CWE weakness data. My understanding is that CWE is free even for commercial use, as long as you keep the notice with it. Have I got that right?**

Yes, according to the CWE Terms of Use as reproduced in the plugin's third-party notices. The Common Weakness Enumeration (CWE) is free for any organization or individual to use for research, development and/or commercial purposes. The MITRE Corporation grants a non-exclusive, royalty-free license for those uses. Copies carry a condition: "Any copy you make for such purposes is authorized on the condition that you reproduce MITRE's copyright designation and this license in any such copy." A copy therefore needs both the copyright designation and the license text.